**From a stdio server to a tested Claude Desktop extension**

Testing a packaged local MCP server in Claude Desktop starts with a double-click on the generated `.mcpb` file, which installs it. To get that file, a developer first installs the CLI:

```bash
npm install -g @anthropic-ai/mcpb
```

Next comes the stdio server itself, written with the MCP SDK, `@modelcontextprotocol/sdk`. The manifest is then generated and the bundle packed:

```bash
mcpb init
mcpb pack
```

The result is an MCP Bundle (MCPB). Its developer should read the MCPB README's guidance on testing and best practices before handing the file to others.